**Giving one folder its own review file in Claude Code**

Suppose a commit touches `src/api/handler.ts` and a REVIEW.md file sits in `src/api/`. Because that folder is above the committed change, a local review in Claude Code also follows the file. This behavior arrived on December 1, 2026, in Claude Code 2.1.334, as folder-level REVIEW.md support for the `/code-review` command.